Replay of MCP events can begin later than the cursor a client supplied. One cause is the client's own `maxAgeMs` limit on replay age passing the cursor, which the server SHOULD report in its first response, whether that is a webhook subscribe response, a poll result or `notifications/events/active`. Another is a ceiling that the server MAY apply regardless of `maxAgeMs`, where reporting is a MUST. Under SEP-3415, the Events extension (created 2026-10-05, status Final), both are signalled with `truncated: true`.